**Q: Financial summary slide: contents and key metrics, per the pitch-deck skill?**

A: In Anthropic's anthropics/financial-services repository, the Pitch Agent plugin's pitch-deck skill includes a content mapping reference that lists five typical content areas for this slide. They are key metric callouts (the headline figures), a historical financials table of actuals, a projected financials table of estimates, growth rates and margins, and trend charts, which are optional. The key metrics it names are Revenue, Growth %, Margins and EBITDA (earnings before interest, taxes, depreciation and amortization). To fill the slide, you typically need actuals for recent years and estimates for future years. Individual templates may differ from this pattern, and the reference says to follow the template's actual structure.